**Q: For Claude API spend limit increase requests, are `actor` and `resolved_by` just user ID strings? I was going to look up the names separately.**

They are objects, and the name is already inside. In the example response of the beta endpoint `GET /v1/organizations/spend_limit_increase_requests`, both `actor` and `resolved_by` have `type` set to `"user_actor"` and carry four more fields: `user_id` (a `user_...` ID), `name`, `email_address` and a boolean `deleted`.

```json
{
  "deleted": true,
  "email_address": "email_address",
  "name": "name",
  "type": "user_actor",
  "user_id": "user_01WxYzAbCdEfGhJkMnPqRsTu"
}
```

The example shows the same shape for both fields. IDs in this `user_...` form are also what the `actor_ids[]` query parameter takes to filter by requester.